**The GKE Agent Sandbox add-on**

The Agent Sandbox add-on is how a GKE cluster gets the controller that self-hosted Claude Managed Agents sandboxes depend on. Enable it with:

```sh
gcloud beta container clusters update CLUSTER --enable-agent-sandbox
```

The cluster also needs a GKE Sandbox node pool, added with `--sandbox type=gvisor`; Autopilot provisions that pool for you. Depending on the GKE version, the add-on serves `v1alpha1`, `v1beta1` or both, and the `cma-sandboxes` Helm chart asks the cluster what it serves.